Some Claude API resources change rarely and are touched once per deploy or on an ad hoc basis. A developer handles them with the Anthropic CLI through calls such as `ant apply`, `list`, `retrieve` and `archive`, along with `--debug`. Agents, environments, skills, vaults and files fall in this group, which is called the control plane and is the part of the API that `ant` is recommended for.